Fetching a Word document or a PowerPoint deck from SharePoint or OneDrive depends on two network allowances beyond the sign-in and Microsoft Graph hosts. Any file download needs the tenant's own SharePoint and OneDrive hosts to be reachable from the member's machine, and Office documents further need `*.svc.ms`, which appears in Microsoft's list of SharePoint and OneDrive endpoints for each supported cloud. An administrator adds both when preparing devices for Claude Desktop's Microsoft 365 connector in Claude for Government.